**Anthropic Java SDK 2.32.0**

Version 2.32.0 of the Anthropic Java SDK, dated 2026-05-13, delivered three features. It added tool helpers for MCP, the Model Context Protocol open standard. It added support for the cache diagnostics beta. It also added the `BetaManagedAgentsSearchResultBlock` types for Claude Managed Agents.